A tutoring app experimented with letting its homework agent pass tasks to helper agents. The experiment is over, and the developer wants the whole delegation setup removed. Leaving it out of later updates has done nothing, because omitted fields are preserved.

Claude Managed Agents (beta) keeps that setup in the agent's `multiagent` block, and passing `"multiagent": null` in an update clears the entire block. With the Python SDK:

```python
client.beta.agents.update(agent.id, multiagent=None)
```

Other SDK languages spell the null in their own way. TypeScript uses `multiagent: null`, Ruby uses `multiagent: nil`, and Java calls `.multiagent(Optional.empty())`. In C# the assignment is `Multiagent = null`, while Rust calls `.multiagent(Nullable::Null)`. Whichever language the tutoring backend uses, the null has to be passed explicitly as the value of the block.